**Pairing session: extending a Go agent's tool list**

*Mira and Tomás are editing a Claude API request built with the Anthropic Go SDK.*

**Mira:** The ticket asks for tool search, web fetch and the advisor tool. I'll write each as an empty literal, the way we did for web search.

**Tomás:** Tool search won't accept that. Those two params are the exception among Anthropic-defined tools. Their `Type` is a string enum, and we have to fill it in.

**Mira:** Show me the regex one.

```go
search := anthropic.ToolSearchToolRegex20251119Param{
    Type: anthropic.ToolSearchToolRegex20251119TypeToolSearchToolRegex20251119,
}
```

**Tomás:** If we pick BM25 later, the struct becomes `ToolSearchToolBm25_20251119Param` and its `Type` becomes `anthropic.ToolSearchToolBm25_20251119TypeToolSearchToolBm25_20251119`. Each struct has its own value.

**Mira:** Web fetch is next. The ticket says pages must not come from the cache.

**Tomás:** Then use `WebFetchTool20260318Param` with one field set:

```go
fetch := anthropic.WebFetchTool20260318Param{UseCache: anthropic.Bool(false)}
```

**Mira:** And the advisor?

**Tomás:** That one changes the call itself. The param is `BetaAdvisorTool20260301Param`. It lives in the beta namespace, so it is used on `client.Beta.Messages.New`, not on the `client.Messages.New` call we have today.

**Mira:** Is anything else on offer beyond web search, bash, text editor and code execution?

**Tomás:** There is `MemoryTool20250818Param` for memory. With web fetch and the two tool-search variants, that makes four more versioned params, plus the beta advisor.

**Mira:** So `search` and `fetch` still need wrapping.

**Tomás:** Yes. Each goes into a `ToolUnionParam` through its matching `Of*` field before it joins the `Tools` slice.